After the first delivery of tiered materials, a teacher gets a short list of ways to take that particular lesson further. The list might propose narrowing scope to just the exit ticket, adding a fourth intervention tier below the prerequisite, writing scaffolds for a named IEP goal area, or layering in tiered ELD with WIDA-banded sentence supports. It holds 3–4 one-line options and must include the FA follow-up prompt found in the subject's reference file. These are the lesson-specific next steps required by Anthropic's `k12-lesson-differentiation` skill.